Assessing build provenance takes significantly less effort than the spec of the SLSA security framework implies, Anthropic says, if a team adopts OpenSSF's reusable workflow, which generates SLSA Level 3 attestations from GitHub Actions. Scanning code in continuous integration is also within easy reach: static application security testing tools carrying OWASP Top 10 and language-specific rules exist in open-source form and inside code hosting platforms. Anthropic names CodeQL on GitHub as the most common place to begin. Both pointers come from Anthropic's article "Preparing your security program for AI-accelerated offense."